The prefix check in Claude's preserved thinking confirms that the conversation before a replayed `thinking` block is unchanged, and `system` and `tools` count as part of that conversation. A deployment that alters either field therefore edits every conversation still open at release time, even though no message was touched. Repair work is not exempt. When a team rewrites its harness, the code that assembles Claude API requests, so that it only appends to history, the new code may build `system` or `tools` differently from before, and open conversations see that difference as an edit too.